# Worked example: a florist picks a first task to automate

Dana runs a flower shop and is taking AI Fluency for Small Businesses on Claude Academy. The course teaches that an AI automation begins with Problem Awareness: an analysis of the real workload that shows what customers ask and which patterns recur. Dana therefore studies her week before building anything.

The course's task audit asks for 5–10 repetitive or time-consuming tasks from the past week of work. Dana lists five: answering customer inquiries, posting social media updates, generating invoices, following up with leads and compiling a sales report.

For each one she notes how often it happens (daily, weekly or monthly), how long it takes each time, whether it is mostly standardized or varies significantly by case, and what follows if it is done imperfectly. Her entry for customer inquiries reads:

- **How often:** daily.
- **Time each:** a few minutes per message.
- **Standardized or variable:** mostly standardized, because people ask about opening hours, the return policy and the services she offers.
- **Consequence of an imperfect answer:** a customer needs a correction.

Those questions match the course's "AI can handle" category, which covers standardized responses, documented information and clear repeatable processes. Dana's hours, return policy and service list are already written down.

The final step is to choose a single task from "AI can handle" or "AI can assist" that would save the most time, considering time saved, frequency and how straightforward the automation would be. Dana writes: "FAQ replies come first because they arrive every day, add up to the most time, and draw on answers I have already documented."